Unwanted changes to a Google Business Profile are what Local Falcon watches for with its feature called Falcon Guard. Claude reaches that monitoring through the Local Falcon MCP server. The tools `listLocalFalconGuardReports` and `getLocalFalconGuardReport` cover its reports, `addLocationsToFalconGuard` adds locations, and protection is controlled with `pauseFalconGuardProtection`, `resumeFalconGuardProtection`, and `removeFalconGuardProtection`.